**Blurring, replacing or removing a background in the Zoom Video SDK for Web**

Three choices exist for a virtual background in the Zoom Video SDK for Web: blur it with `'blur'`, replace it with an image URL, or clear it with `undefined`. A preview takes a canvas and an image through `previewVirtualBackground` and ends with `stopPreviewVirtualBackground`. Applying the choice is the job of `updateVirtualBackgroundImage` on the `Stream` media object. When reading the state, watch the spelling: the type is `VirtualBackgroundStatus`, but its getter is `getVirtualbackgroundStatus()`, with "background" uncapitalized.

```typescript
stream.previewVirtualBackground(canvas, image);
stream.stopPreviewVirtualBackground();
stream.updateVirtualBackgroundImage(image);
```